Every request for user input that a Model Context Protocol (MCP) server sends through a client has to be associated with a specific client and a specific user. Tying the request to only one of the two falls short, since the 2026-07-28 specification lists both identities and uses the keyword MUST. The server is the party responsible for making the association. This binding rule is among the security considerations for elicitation, the MCP feature that lets servers gather information from users during an interaction.